# Questions and answers about Claude Code cloud sessions: access and billing

**Which plans include cloud sessions?**
A cloud session is a Claude Code session that runs on cloud infrastructure. Pro, Max, Ultra, and Team plans include the feature. Enterprise users have it when their seat includes Claude Code.

**Our organization uses custom roles. Is the right plan enough?**
Not for a user whose access is governed by custom roles. That user also needs a role carrying the cloud sessions permission in order to start sessions on Anthropic's infrastructure from the browser, apps, or terminal. An Owner adds the permission to one of the user's roles at **Organization settings > Roles**.

**Does the cloud VM appear as an extra charge?**
No. Nothing is billed separately for the VM. The session counts toward the plan's usage limits together with everything else the user does in Claude and Claude Code.

**Is the browser the only way in?**
Claude Code on the web, at claude.ai/code, is one entry point among several. The Claude mobile app has a **Code** tab for starting sessions. In the Desktop app, the user selects an environment listed under **Cloud** in the environment selector. In a terminal, the command is `claude --cloud`.

**How do cloud scheduled tasks relate to cloud sessions?**
Cloud scheduled tasks are scheduled and triggered runs, and each run is carried out as a cloud session. Like any other cloud session, such a run counts toward the plan's usage limits.